Managed Agents webhooks are unconfirmed on Claude Models on Google Cloud (Anthropic managed), meaning that support was not verified either way. Thinking block-binding controls (`thinking.block_binding` with `input_transformations`) have the same status. Test either one on this platform before writing code that depends on it. OpenTelemetry tracing of API spans (destinations) is conditional in a different way: it counts as available on the Anthropic-managed platform only if the API tracing documentation page names that platform.